How soon a new Claude API feature becomes usable through AWS depends on the offering. On `bedrock-mantle` and `bedrock-runtime`, availability is set by the Amazon Bedrock release schedule. A team that wants features typically on the day they reach the Claude API, allowing for some feature limitations, gets that timing from Claude Platform on AWS.